# How to set up a binder-gauntlet session in a new environment

These steps follow the binder-gauntlet skill from Anthropic's anthropics/life-sciences repository, which validates designed protein binders (Part A), profiles their developability (Part B) and records the results in a dossier (Part C).

**1. Take stock of the tools.** The skill is method-only and uses no network access and no model calls. Part B's sequence checks run with a bundled python3 script that needs only the standard library. Structure-based checks use whatever structure predictors and python structure libraries (biopython, freesasa, DSSP) the session has.

**2. Test the script.** On first use in a new environment, run:

```bash
python3 "${CLAUDE_SKILL_DIR}/scripts/sequence_profile.py" --self-test
```

The output should end "self-test passed".

**3. Choose where to write.** Use a working folder in the user's directory, for example `gauntlet/<target>/`, with one sub-folder per round. The skill's own folder is never written into.

**4. Profile the shortlist.** Give `sequence_profile.py` one or many sequences, either as a FASTA file or with `--seq`. It returns one row per design, as CSV or with `--json`, covering size, pI and net charge, GRAVY, A280 measurability, cysteines, liability motifs with their positions, hydrophobic and charged windows, and candidate protease sites. The skill tells Claude to run it on the shortlist every round instead of re-deriving the motif rules.

**5. Route the GPU work.** Where GPU work is dispatched as Kubernetes or Slurm jobs rather than run in the session, every structure-prediction run in Part A goes out as a batch job, submitted the way the session submits its other GPU work. That covers complex re-predictions, monomer refolds, co-folds and the controls. Part B, the superpositions and the write-up stay in the session.